**Experienced ops person here. We want many parallel Claude Managed Agents sessions sharing one memory store on our own infrastructure. Any topology constraint?**

Yes: give every session its own sandbox. A self-hosted SDK worker (`EnvironmentWorker` in Python, TypeScript or Go) mounts a store at a path under `/mnt/memory/` that is derived from the store's name and can't be changed. Two sessions attaching the same store would need that identical path, so they can't mount it on one host at the same time.

The sandbox-per-session pattern resolves this automatically. A poller on the host, either `ant beta:worker poll --on-work` or the SDK poller, claims work items and starts a fresh container for each one. The container's entrypoint runs the SDK worker's `handle_item()`, which memory stores require.